**My Zoom MCP call failed with `-32001 Invalid access token, does not contain scopes:[meeting:read:assets,...]`. I take it the part in brackets is the scope I'm missing?**

Yes. In the Zoom plugin's zoom-mcp runbook, errors of the form `-32001 Invalid access token, does not contain scopes:[...]` point to the scope named in the brackets. For your message, add `meeting:read:assets` and mint a new user token.

The runbook covers four variants. A missing `meeting:read:search` (the semantic-search scope) has the same fix: add it and mint a new user token. For `cloud_recording:read:list_user_recordings` (recordings list) and `cloud_recording:read:content` (recording content), the listed fix is to add the scope.